Anthropic's "The AI Investment Firm" guide tells digital asset firms to begin with Claude on engineering, smart-contract review, and exchange-versus-chain reconciliation. Two distinctive processes are listed for this strategy. On-chain data is treated like any other market data. Unsigned transactions are decoded and simulated, which lets the signers see what they're approving.